**What `@anthropic-ai/claude-code` puts on disk**

The `@anthropic-ai/claude-code` npm package delivers the same native binary that Claude Code's standalone installer delivers. The binary comes through an optional dependency specific to the platform, for example `@anthropic-ai/claude-code-darwin-arm64`. After npm fetches that dependency, a postinstall step links the binary into place. Although npm performs the installation, the resulting `claude` binary does not itself invoke Node when it runs.